Belvo MCP, the Claude marketplace connector that lets Claude use a person's own financial information, has 19 tools in total. Sixteen fall into groups marked by a prefix: six fiscal tools, six open finance tools, two tools for Mexican IMSS records and two for Brazilian INSS records. The remaining three stand outside those groups:

```
get_connection_link
list_connections
list_products
```